Telling one filter value from the next in a TRES Finance ledger URL depends on how commas are written. A plain comma separates distinct array items, as in `platforms=ethereum,bitcoin`, and a comma that is part of one value has to be encoded instead. All values are URL-encoded in general, which turns spaces into `%20`, so `All time` appears as `All%20time`. Claude follows these rules under tres-ledger-link, the skill in the TRES Finance plugin for Claude Code that builds Transactions tab links.